A production application should have type-aware ESLint rules enabled, in the advice of the React + TypeScript + Vite template README in anthropics/riv2025-long-horizon-coding-agent-demo, an archived Anthropic repository. The first step is to remove `tseslint.configs.recommended`. In its place goes the type-checked recommended set, or a stricter set as an alternative, and a stylistic set can optionally be added. The names are `...tseslint.configs.recommendedTypeChecked`, `...tseslint.configs.strictTypeChecked` and `...tseslint.configs.stylisticTypeChecked`. A project that chose the recommended set plus stylistic rules would write:

```js
extends: [
  ...tseslint.configs.recommendedTypeChecked,
  ...tseslint.configs.stylisticTypeChecked,
],
```